# Naming the role objects in a client library

Wen is a freelance backend developer writing a small wrapper around the role endpoints of the Claude Compliance API. She wants the types in her code to carry the same names as the official reference, so that a colleague can match one to the other.

The Roles reference of the Claude Compliance API defines two response objects:

- `RoleRetrieveResponse`, under the heading "Role Retrieve Response"
- `RoleListResponse`, under the heading "Role List Response"

Each is typed as an `object`, and each has the same one-line description: "Role information for compliance responses." Since the descriptions are identical, that line cannot tell Wen which object she is looking at, but the names can. She therefore declares two types in her wrapper, one called `RoleRetrieveResponse` and one called `RoleListResponse`, spelled exactly as the reference spells them.